**A conversation about status and retention in Claude Managed Agents**

Two engineers were going over permission policies, the Claude Managed Agents settings that control which agent, MCP, and custom tool calls can run.

**Priya:** Is there a switch that turns permission policies on?

**Tomas:** No. In the Managed Agents API they are always on. They are a beta feature on every model, though, and they require the beta header `managed-agents-2026-04-01`.

**Priya:** When a session has done its work, does its transcript go away?

**Tomas:** It stays until we delete it. A session is a stateful resource.

**Priya:** Then how does that fit with zero data retention?

**Tomas:** Managed Agents is not eligible for ZDR. A single exception exists, which is self-hosted Managed Agents under Legacy ZDR.

**Priya:** Does the self-hosted exception carry over to HIPAA?

**Tomas:** That exception is about ZDR. Managed Agents is not HIPAA eligible, and the exclusion extends to all of its sub-features, permission policies among them.

**Priya:** I assumed those terms were only about sessions, since that is where the transcripts are.

**Tomas:** They apply to three endpoints: `/v1/agents`, `/v1/sessions`, and `/v1/environments`. Agents and environments fall under the same status as sessions.

**Priya:** So setting a strict policy such as `always_ask`, where each call waits for approval, changes none of that.

**Tomas:** Right. A policy controls when an enabled tool runs, and the data handling status covers Managed Agents as a whole.